**Finding a way to get internal tools built on company data**

Priya runs operations at a logistics firm. She wants three things: reporting views, some automation for routine work, and AI agents that can act on the company's own records. Her IT director will agree only if his team stays in charge of the result.

One candidate is Major, a partner product listed on the Claude Marketplace at claude.com. It appears under the heading "Enterprise App Building | Powered by Claude." Its listing sums up the offer in one line: "Build dashboards, automate workflows, and run agents on your company's data, governed by IT."

That line covers each of Priya's three needs, and the phrase "governed by IT" addresses the director's condition. The description is the listing's own, and it can be read at https://claude.com/marketplace/agents-products/major.